**Keeping a hand-made list of our Claude agents and the MCP servers they use has stopped working. Can something build that list for us?**

Zenity does this automatically. It is one of the integrations built on the Claude Compliance API, and it discovers and inventories all Claude agents, MCP servers, connected resources, and non-human identities. Beyond the inventory, Zenity maps the relationships among them and their security posture from the moment a session starts.

Access to the Compliance API comes with Claude Enterprise plans and is also available to Claude Platform customers. For Claude Enterprise, the Primary Owner enables it under Organization settings > API, and the "+Create key" button under Keys on that page creates an access key. The Zenity setup guide explains the connection.